Every time Fatima shows her market estimate to the board of her energy startup, a director asks what happens if growth is slower. She answers by saving copies of the spreadsheet and overwriting cells by hand, and she now has six versions that she cannot tell apart.

If the Excel workbook came from a market sizing in Claude Cowork, a follow-up prompt can make its calculations interactive. The result is a sensitivity model: an Excel model in which she adjusts key assumptions and sees how the market size changes. She continues the conversation with:

```
Turn the Excel into a sensitivity model. Let me adjust the growth rate, market penetration, and competitive capture assumptions to see different scenarios.
```

At the next meeting she changes the growth rate in that one workbook and shows the director the new figure.